**Q: I figured that if I commit a plugin to our repo's Claude Code settings, my teammates get it automatically with nothing to do. Right?**

Only partly. Adding a plugin to the `enabledPlugins` project setting turns it on for everyone who works in that repository, so that is the right setting for a team-wide choice. It does not replace installation: each person still has to install the plugin themselves.

Take the TypeScript code intelligence plugin, which connects Claude to a language server. After you add it to `enabledPlugins`, a teammate working in a terminal still runs `claude` and enters:

```shell
/plugin install typescript-lsp@claude-plugins-official
```

Code intelligence plugins have one more per-person requirement: the language server binary for that language must be on each developer's machine.